**Claude Cookbook RAG guide, Level 2: where do the overall scores get saved, and under what keys?**

They go to `evaluation/json_results/evaluation_results_level_two.json`. The Python notebook for retrieval augmented generation (RAG), published July 2, 2024, writes one JSON object for Level 2, its Summary Indexing stage, which embeds each chunk's heading, text and summary together. The object has six keys: a `name` set to "Summary Indexing" and five aggregate metrics, including MRR (mean reciprocal rank).

```python
with open("evaluation/json_results/evaluation_results_level_two.json", "w") as f:
    json.dump(
        {
            "name": "Summary Indexing",
            "average_precision": avg_precision,
            "average_recall": avg_recall,
            "average_f1": f1,
            "average_mrr": avg_mrr,
            "end_to_end_accuracy": e2e_accuracy,
        },
        f,
        indent=2,
    )
```

This file holds only the aggregates. Per-question results are written separately, to `evaluation/csvs/evaluation_results_detailed_level_two.csv`.